**Auto mode's server-side classifier and long conversations in Claude Code**

Auto mode with the server-side classifier, which runs a safety check on tool calls, was improved in Claude Code 2.1.302 (October 16, 2026). When a conversation was too long for the safety check, Claude Code began compacting the conversation. Before that release, the same situation led to every checked tool call being denied.